Two minimums keep compaction summaries from running out of space on Claude Opus 5.6. The general floor is 16,000 tokens. It rises to 64,000, together with a streamed response, when the effort level is `xhigh` or `max`. Both values go in `max_tokens`, which appears as `MaxTokens` in C# and Go and as `maxTokens` in Java and PHP. Compaction itself is in beta.